# Design note: desktop automation on Claude Haiku 5.5 with the SDK toolset classes

**Goal.** Move a form-filling assistant from Claude Haiku 4.5 to Claude Haiku 5.5 (`claude-haiku-5-5`), and stop maintaining a hand-written tool loop.

**Division of labor.** Python SDK 1.12.0 and TypeScript SDK 0.132.0 introduced classes, in beta, for the browser use tool and the computer use tool. We subclass one and implement one method per tool. The browser or desktop automation behind those methods is ours to provide.

| Our code | The SDK |
|---|---|
| The subclass, with a method for each tool | Runs the tool loop |
| The URL and file policies for the browser | Runs those policies |
| The approval callback | Runs the callback |

**Tool version per platform.** The old code declares `computer_20250124`, which Claude Haiku 5.5 rejects with a 400 error. The replacement depends on where the request goes:

- Claude API and Google Cloud: the `computer_toolset_20260801` toolset.
- Amazon Bedrock: `computer_20251124`.

**Request fields to remove.** On Claude Haiku 5.5, each of the following can produce a 400 error: `budget_tokens` for manual extended thinking, the sampling parameters `temperature`, `top_p`, and `top_k`, and a prefilled assistant message. The shared request builder must stop adding them for this model.

**Conversation history.** The current assistant edits its tool list midway through a task and rewrites older turns to shorten them. On Claude Haiku 5.5, a request that returns thinking blocks after `system`, `tools`, or earlier turns have changed can also fail with a 400 error. The new design fixes the system prompt and tool list at the start of a task and only appends to the history.